After an upgrade meant to let a website-testing bot receive screenshots, every call starts failing with a 400 error. The developer had appended the new beta name and left the old one in place:

```
anthropic-beta: mcp-client-2025-11-20,mcp-client-2026-11-21
```

Both names are beta headers of the MCP connector (beta), which connects the Messages API to remote Model Context Protocol servers, and each selects a different connector version. The API returns a 400 error for any request that combines `mcp-client-2026-11-21` with another `mcp-client` header. Removing the older name resolves it:

```
anthropic-beta: mcp-client-2026-11-21
```

In the Python SDK the equivalent is passing `betas=["mcp-client-2026-11-21"]` to `client.beta.messages.create`. Beta names for other features may still accompany it. The conflict arises only when a second name starting with `mcp-client` appears in the same request.